# Worked Example: Serving Documents as MCP Resources (TypeScript SDK v1)

A resource in an MCP (Model Context Protocol) server exposes data for URI-based access. The Node/TypeScript guide in the mcp-builder skill of Anthropic's anthropics/skills repository builds one for documents. That guide covers v1 of the TypeScript SDK (`@modelcontextprotocol/sdk`) and is meant only for projects that already depend on v1; new servers should use the v2 guide.

```typescript
server.registerResource(
  {
    uri: "file://documents/{name}",
    name: "Document Resource",
    description: "Access documents by name",
    mimeType: "text/plain"
  },
  async (uri: string) => {
    const match = uri.match(/^file:\/\/documents\/(.+)$/);
    if (!match) {
      throw new Error("Invalid URI format");
    }

    const documentName = match[1];
    const content = await loadDocument(documentName);

    return {
      contents: [{
        uri,
        mimeType: "text/plain",
        text: content
      }]
    };
  }
);
```

The first argument is a config whose `uri` is a template with a `{name}` placeholder. The second is an async handler that receives the URI, pulls out the name with a regular expression, and throws "Invalid URI format" when the pattern fails. On a match it loads the document and returns it inside a `contents` array.

A second call lists the available documents dynamically:

```typescript
server.registerResourceList(async () => {
  const documents = await getAvailableDocuments();
  return {
    resources: documents.map(doc => ({
      uri: `file://documents/${doc.name}`,
      name: doc.name,
      mimeType: "text/plain",
      description: doc.description
    }))
  };
});
```

Fetching a document by name fits the guide's criteria for a resource: data access with a simple URI-based parameter, over data that is relatively static or template-based. The guide recommends a tool instead when an operation is complex enough to need validation and business logic, or when it has side effects or a complex workflow.